**`ant auth login --profile admin --admin` in EFS setup**

`ant auth login --profile admin --admin` signs the `ant` CLI in with admin access. A platform setting up Enterprise Frontier Safeguards (EFS, in beta) for Claude on Google Cloud uses it before the Admin API calls that register an encryption key and save buckets, because a Console Admin API key can't save buckets or keys. The full sequence clears the API key variable, signs in, and exports an access token:

```bash
unset ANTHROPIC_API_KEY
ant auth login --profile admin --admin
export ANTHROPIC_AUTH_TOKEN=$(ant auth print-credentials \
  --profile admin --access-token)
```